A bike-rental company already hosts its booking tools at a URL that speaks MCP, the protocol through which a server offers tools to an agent. A developer there began writing wrapper functions to relay each call by hand, then wondered whether the agent could be pointed at the server.

Claude Managed Agents lets the agent declare the server. In the TypeScript SDK, the beta method `client.beta.agents.create` accepts an `mcp_servers` array, where an entry gives `type: "url"`, a `name` and the `url`.

```typescript
const agent = await client.beta.agents.create({
  name: "MCP Agent",
  model: "claude-opus-5-6",
  mcp_servers: [
    { type: "url", name: "my-tools", url: "https://my-mcp-server.example.com/sse" },
  ],
  tools: [{ type: "mcp_toolset", mcp_server_name: "my-tools" }],
});
```

The `mcp_toolset` entry refers to the server by that name. No authentication belongs in the declaration, since credentials go in a vault attached to the session. Agents are persistent, so he creates this one once and stores `agent.id`.